**Q: Asking for a SaaS team whose customers chat with Claude through our app. What route, if any, gets us a log of Anthropic employees viewing that content?**

The feature you mean is Access Transparency, which writes `anthropic_access` events to the Compliance API Activity Feed. For platform deployments like yours, which serve Claude to their own end users, it is not available on request. Attaching a customer-managed encryption key can turn it on, though.

There is one exception to check: if you offer Enterprise Frontier Safeguards to your customers, separate guidance on when and where Access Transparency turns on applies to you instead. Contact your Anthropic account representative to discuss your use case.